**Q: Same field name, so same type, surely? I gave my vault `DisplayName: "Alice"` and wrote the credential's name the identical way.**

The two fields share a name but are written differently in the Go SDK for Claude Managed Agents (beta). On the vault, `DisplayName` in `anthropic.BetaVaultNewParams` is a plain string. On a credential stored inside that vault, `DisplayName` in `anthropic.BetaVaultCredentialNewParams` is wrapped with `anthropic.String`:

```go
vaultParams := anthropic.BetaVaultNewParams{
    DisplayName: "Alice",
}

credentialParams := anthropic.BetaVaultCredentialNewParams{
    DisplayName: anthropic.String("Alice's Slack"),
    // Auth: ...
}
```

Your vault line is already right. Change the credential's line to the wrapped form before passing it to `client.Beta.Vaults.Credentials.New`.